A freelance developer writes admin scripts for three clients and hopes one script can report, for each client, which roles may use a given connector. One client is on Claude Enterprise, one has only a Claude Console organization, and one is on Claude Enterprise with HIPAA readiness enabled. The call for this job is List Connector RBAC Roles (`GET /v1/organizations/connectors/{connector_id}/rbac_roles`), which shows what every role-based access control role grants for one Connector. It will work for the first client alone. The Connectors API that contains it is in beta and is offered only to Claude Enterprise organizations. Claude Platform (Claude Console) organizations are excluded, and so are organizations that have HIPAA readiness enabled. For the eligible client, the script also needs the `anthropic-beta: ce-connectors-2026-09-16` header on each request.